Someone who wants a printable crossword about a topic, a list of words or a person can ask Claude for one through a plugin from the Claude marketplace. Claude takes the request and returns a sheet ready to print. Pagespool makes this plugin, and it appears in the marketplace under the name Crossword Puzzle Maker.